A list of every step that might help a customer is a backlog, not a plan for the week. To get only the moves you will really carry out, put a number in the request to Claude Cowork. The account tracking prompt does this by ending with "the two actions to take this week", an instance of stating how many items you want.